**Can a lost Claude API key secret be fetched through the Admin API lookup?**

No. Looking up an organization's API key by ID yields descriptive information, and the secret itself is always withheld. What the example response shows instead is a shortened string, `sk-ant-api03-R2D...igAA`, with the middle replaced by three dots. That value sits in the `partial_key_hint` field returned by Retrieve API Key, the Admin API endpoint that requires an Admin API key and is intended for programmatic key management.